**So I asked Claude to look at an event page, and it's locked behind a passcode the organizers gave everyone. Can Claude deal with that, or am I stuck?**

Claude can often handle it. When a page in the built-in browser asks for a shared passcode, such as one for an event, Claude can ask you for it or offer one that it found. Keep in mind that a passcode Claude finds stays in the chat.

A few conditions apply. You need the latest version of Claude Desktop, and passcodes aren't available in every organization. On Team and Enterprise plans, the **One-time sign-in codes** setting must be on before Claude can offer a passcode it found.